# How to convert existing static forms into interactive PDFs with Claude

A static form displays its labels and blanks but gives the reader nothing to click or type into. Claude can turn such documents into interactive PDFs that people fill out directly in their PDF reader. It can build text fields, checkboxes, drop-downs, clickable links and multi-page layouts, and it handles the technical side while you concentrate on the information you want to collect.

**Step 1: Upload the prior forms.** Add your existing forms to the conversation and have Claude make batch edits that add the interactive elements.

**Step 2: Begin with your default model.** That is the recommended starting point. The setting to adjust from there is the effort level, which you change in the model menu beside the send button.

**Step 3: Match the effort level to the form.** Simple forms get faster answers at a lower effort level. Raise the level when a form has a complex layout or unique design elements.

**Step 4: Download the PDF.** The preview that appears in chat shows the visual design. Testing interactivity requires the actual PDF file.

**Step 5: Test before you distribute.** Open the downloaded file and run three checks:

- Click the fields.
- Try the dropdowns.
- Check the tab order.

Share the form once all of these work correctly.